During onboarding, Mei follows a colleague's instructions for the Claude Desktop **Code** tab: "Pick where it runs in the row under the prompt box." On her screen, a new session shows that choice above the box, and the session details panel her colleague mentions is nowhere to be found.

Mei has the earlier layout of the Code tab. The sign is the position of the environment, the setting for where Claude runs: above the prompt box means the earlier layout.

In this layout she selects the environment, along with any project folder or repository, above the prompt box. The permission mode and the model are set in the row beneath it. Two things are missing from the earlier layout: the session details panel, and saved local and SSH environments.